**Worked example: sizing a task budget for a coding agent**

A team runs a coding agent on the Claude API and wants to try task budgets, a beta feature, available on only some current Claude models, in which the model sees a token allowance for the task and paces itself. They have confirmed that their model supports it and that their requests stream.

**Measure without a budget.** The team runs its eval with no budget and logs the tokens spent on each task. The starting value is the 99th percentile of that distribution, the level that 99 percent of tasks stay at or under.

**Test around the starting value.** They run the eval at the 99th-percentile budget, then at higher and lower values, one change at a time. Each task gets its budget on the first request and keeps it, since altering it partway through would invalidate the prompt cache.

**Know what to expect.** In Anthropic's coding measurements, tightening the budget lowered pass rate by a few points while cost per task dropped by a much larger share. The loss in pass rate grew as budgets got tighter, so each further cut needs its own look.

**Respect the lower bounds.** A budget under the documented floor is rejected. Very tight budgets can also produce refusal-like behavior, so the team reads outputs at the low end as well as scores.

**Check adherence.** The budget is advisory: it steers the model without halting it. For each run, the team compares actual token spend with the budget to see whether the model kept to it.